The `jq` filter `first(.content[] | select(.type == "text")).text` returns the text of the first text block in a Claude Messages API response. In a shell, capture the cURL output in a variable and pipe it to the filter. The `-r` flag removes the JSON quotes from the printed string.

```bash
response=$(curl -s https://api.anthropic.com/v1/messages \
  -H "Content-Type: application/json" \
  -H "x-api-key: $ANTHROPIC_API_KEY" \
  -H "anthropic-version: 2026-10-21" \
  -d '{"model":"claude-opus-5-6","max_tokens":16000,"messages":[{"role":"user","content":"Hello"}]}')

echo "$response" | jq -r 'first(.content[] | select(.type == "text")).text'
```